A regional historical society has thousands of scanned letters, photographs and PDF newsletters in German, Polish and English. Its volunteer developer wants them summarized in bulk, with answers that point back to the original documents, and billed to the society's Google Cloud account.

Claude Models on Google Cloud (Anthropic managed) is the Claude API run by Anthropic, with Google Cloud handling access and billing, and it supports each piece. The Files API holds uploads, batch processing handles the volume, and PDF support, vision (images) and multilingual support cover the material. Citations and search results suit the answers that must point to documents, and token counting helps size the job.

The offering also supports Agent Skills (custom and pre-built), data residency, SDK middleware, and OpenTelemetry with API tracing and SDK tracing. Each feature's page lists the models that support it under Availability.